A wealth adviser who is learning equity research asks how much each valuation approach should count when they disagree. The initiating-coverage skill in Anthropic's anthropics/financial-services repository gives typical ranges in its Task 3 (Valuation Analysis) workflow.

Discounted cash flow (DCF) usually takes 40-60%, and sits higher in that band when forecasts are reliable. Trading comps, which value the company from the multiples of listed peers, take 25-40% and reflect market sentiment. Precedent transactions, based on multiples from past acquisitions, take 10-25% and stay at the lower end unless M&A is likely.

These are typical weightings, not fixed values. The weights multiply each method's base per-share value, and the results are added into the weighted-average target. The workflow's quality checklist asks that the chosen weighting be explained and appropriate.